A bakery takes custom cake orders through a Claude API chat. Its contractor was hired to make it quicker and feels obliged to deliver some edit, even though none of the ideas tested holds up.

`/claude-api latency-optimize` carries no such obligation. When the findings support leaving the application alone, it says "no changes recommended", and that counts as a result. A companion verdict exists for timings: if the difference between the current setup and a change lies inside the noise, meaning the normal variation among timings, it says "can't tell".

Both follow from the bar for a win, which requires the project's quality eval to hold and a measured drop in the wait on this workload. The contractor can pass either verdict to the bakery as the outcome of the work.